Six settings describe how a Go orchestrator polls a Claude Managed Agents self-hosted environment: which environment (`EnvironmentID`), which key (`EnvironmentKey`), blocking behavior (`BlockMs`), re-claiming from dead workers (`ReclaimOlderThanMs`), stopping on an empty queue (`Drain`) and posting a stop signal on exit (`AutoStop`). They are the fields of `environments.WorkPollerOptions`, which you pass to `environments.NewWorkPoller`. On the resulting poller, advance with `poller.Next()`, read the item with `poller.Current()` and check for failure with `poller.Err()`.